**Did we ever start that directory entry, and is it still there?**

Kwame, a product manager, took over a project from a colleague who had planned to list the company's MCP (Model Context Protocol) server in a directory. He cannot tell whether a draft was ever begun or later thrown away.

Two activity types in Anthropic's Compliance API feed (`GET /v1/compliance/activities`) answer this. `mcp_directory_server_created` is recorded when the organization creates a draft MCP directory listing. `mcp_directory_server_deleted` is recorded when the organization deletes its listing.

```
GET /v1/compliance/activities?activity_types[]=mcp_directory_server_created&activity_types[]=mcp_directory_server_deleted
```

Each one identifies the listing through `mcp_directory_server_id`, its tagged ID, so Kwame can see whether a creation has a matching deletion. A creation record only shows that a draft existed; publication is logged separately as `mcp_directory_server_published`.